For a mobile game studio's server team, the hard part comes after the rollback. Service is healthy again, the engineer goes back to bed, and by the next afternoon nobody has written the real fix or recorded what happened.

Claude Tag carries the incident past that point when it works in the team's on-call channel with the code host connected. After the on-call engineer approves a rollback in the alert's thread, Claude runs the runbook's rollback step through the channel's deploy connection, if the admin has given it that access, and confirms the recovery. Later it posts the fix as a draft pull request, together with an incident summary page. The studio's developers begin the next day with a proposed code change in draft form and a written account of the incident.